On earlier Claude models, a developer could set the amount of thinking by hand with `budget_tokens`, a mode named extended thinking. Claude Sonnet 5.6 works another way. The model itself judges how much thinking a request calls for, it does so on every request, and the developer influences the depth through the effort parameter, which is `medium` on the Claude API unless set otherwise. This always-on behavior is called adaptive thinking.